### Prices beyond the model I'm already using

**Question.** First week building on Claude. I know Claude Sonnet 5.5 costs $2 per million input tokens and $10 per million output tokens, but I'd like to compare against the rest of the models before committing. Where are all the rates?

**Answer.** The full price list for Claude models is the Pricing page on Claude Platform, at https://platform.claude.com/docs/en/about-claude/pricing. Prices are quoted per MTok, meaning per million tokens. Base input and output rates vary widely across the lineup: Claude Fable 5.2 is $8 / $40, Claude Opus 5.6 is $4 / $20, Claude Sonnet 5.6 matches Claude Sonnet 5.5 at $2 / $10, and Claude Haiku 5.5 starts from $0.10 / $0.50. Use the Pricing page for the complete list.